Claude Opus 4.1 is a retired Anthropic model. Anthropic posted the retirement in its changelog on Aug 5, 2026, under the "Deprecated" label for API accounts. The model's ID on the Claude API was `claude-opus-4-1-20250805`, and since the retirement, requests sent to that ID return an error.